`ANTHROPIC_ENVIRONMENT_KEY` may be named in an error from the worker inside a per-session container on a self-hosted Claude Managed Agents environment, yet supplying it is a mistake. The key would let that container access all of the environment's sessions. Check two other things. First, confirm the worker's version is at least `ant` CLI 1.32.0, Python SDK 1.5.0, TypeScript SDK 0.125.0 or Go SDK 1.72.0. Second, confirm that `ANTHROPIC_WORK_SECRET`, the per-session credential taken from the work item's `secret` field, actually reached the container.